**Documentation search in the Confidence plugin**

The Confidence plugin for Claude Code does more than manage feature flags on the Spotify Confidence platform. It also lets a user search two kinds of reference material: the Confidence documentation and the SDK integration guides. According to the plugin's marketplace listing, these searches happen without the user leaving their workflow, alongside the tools for creating, listing, updating, resolving, targeting and archiving flags.